Claude Code sends the entire conversation again with each request that follows a tool call. A typical turn is therefore lopsided, with tens of thousands of tokens going in and a few hundred coming out. Lydia Hallie's August 2026 article breaks the per-turn bill into three parts: cache reads on the history, full input price on whatever is new, and output price on the response. Subscribers don't see these prices directly, but the same requests draw down their limits.